An account manager at a three-person agency serves several clients, and their designs have piled up in one unsorted heap. A colleague needs access to some of them, and one client's developer has asked for an address that serves link preview images for a blog.

With the Orshot connector, Claude can organize Orshot templates in folders, share them with a team, and switch between client workspaces. That lets the manager sort templates, pass them to the colleague, and move from one client's workspace to another's.

For the developer, Claude can mint signed dynamic URLs for OG images, the preview pictures shown with shared links, and for embeds. The connector's tools include `orshot_create_template_folder`, `orshot_create_dynamic_url` and `orshot_configure_embed`. The manager asks Claude to create the folders, share the templates and mint the URL.